**Node and Bun compared for TLS termination in Anthropic Sandbox Runtime**

The `network.tlsTerminate` option of Anthropic Sandbox Runtime (srt) decrypts a sandboxed client's TLS tunnels inside the SRT process. The JavaScript runtime hosting that process matters only when the option is set; without it, nothing changes on any runtime.

**Support.** The feature depends on an `http.Server` that serves a connection passed to it with `emit('connection')`. Node's server does this, and Bun's does from version 1.4. On an older Bun, `SandboxManager.initialize` throws before it starts anything and names the runtime it found:

```
tlsTerminate needs Node, or Bun 1.4 or later (this is Bun 1.3.13)
```

An executable made with `bun build --compile` runs on the Bun that built it.

**Downloads.** The runtimes behave alike. A response to a client that is not reading waits once about 1 MiB is queued for that client, or once 256 MiB is queued across all tunnels.

**Uploads.** Here they differ. When an upstream stops reading, Node itself holds back the request body. Under Bun the proxy pauses a tunnel at 4 MiB of buffered body, or when the shared 256 MiB is used, but the pause works only on a connection handed to the proxy by its host. The proxy that `SandboxManager` runs accepts its own connections, and Bun goes on reading them while paused, so the upload is buffered without bound. srt's README describes this as a limitation of the runtime and advises Node wherever a sandboxed process may upload more than the host can hold.

**Changes from the earlier per-tunnel listener.** Bun now answers `400` to an HTTP/1.1 request with no `Host` header inside a tunnel, matching Node's parser. On either supported runtime, `filterRequest` receives a lower-cased `sni`, and an upload is cut after 300 to 360 s without movement, not 300 s after it began.